"Long Running Agents: How Outtake built a cyber investigator on Claude" is an on-demand webinar on claude.com whose speakers come from both Outtake and Anthropic. It includes a live demo of Outtake's Recon Agent, a cyber investigator built on Claude. The session also promises practical takeaways for two audiences: builders who are creating long-running agents, and defenders who are reimagining security workflows.